Marking a checkbox on a PDF that lacks fillable fields requires a box telling the fill step where the mark goes. When the checkbox was detected during structure extraction, its rectangle already sits in `form_structure.json`, so the box is written as `entry_bounding_box = [checkbox.x0, checkbox.top, checkbox.x1, checkbox.bottom]` with the values taken as they are. That rule comes from Approach A (Structure-Based Coordinates) in FORMS.md, the form-filling instructions of the pdf skill in Anthropic's anthropics/skills repository.